Before you add a second install to move a Claude Enterprise MCP tunnel to a new certificate option, check whether other certificate work is still open on that tunnel. One task must come first in the order: if you have started swapping a certificate authority (CA) and haven't completed it, the option change waits. That prerequisite is finishing any CA replacement in progress.